# Design note: per-request routing and attribution fields in the Claude Messages API

Our shared client wraps `POST /v1/messages` for several internal teams. Four optional body parameters concern where and how a request is served, or whom it belongs to, and the wrapper exposes each one separately.

**Region.** `inference_geo` names the geographic region where inference is processed. The wrapper leaves it out unless a team sets it, in which case the omitted field falls back to the workspace's `default_inference_geo`.

**Capacity.** `service_tier` has two values, `"auto"` and `"standard_only"`. It determines whether a request draws on priority capacity, when that is available, or on standard capacity.

**Speed.** `speed` takes `"standard"` or `"fast"`. The second value turns on fast mode, meaning inference with a high rate of output tokens per second. Certain models need the `fast-mode-2026-02-01` beta header whenever `speed` is `"fast"`, so the wrapper must be able to attach that header per model. Speed and capacity are different parameters, and the wrapper does not merge them into one setting.

**End user.** `metadata.user_id` is an external identifier for the user associated with the request, up to 512 characters. Anthropic may use it to help detect abuse. It should be opaque, such as a UUID or a hash value, and must not carry identifying information like a name, email address or phone number. The wrapper sends the account UUID.

```json
{
  "service_tier": "standard_only",
  "speed": "standard",
  "metadata": {"user_id": "3f2b8c1e-7a4d-4e59-9c10-6d5a2f0b8e47"}
}
```